**How often should I rerun the replay probe while migrating to preserved thinking, and can I swap in fresh conversations each time?**

Run it only once the first-break pair is clean, and keep the same slice of conversations. The probe is the end-to-end re-measure in a Claude API preserved-thinking migration, for models such as Claude Fable 5.1. The first-break pair is the two requests where a conversation first lost thinking blocks, and clean means that every attribution line `prefix_diff.py` printed for it, one per history edit, is gone. An earlier run shows unchanged breaks.

On the rerun, compare two things against the previous kept state, meaning the harness with the fixes you have kept so far: the share of conversations with a break, and the turn of the first break.